**Q: What happens in rfq-to-quote when something gets a "no" partway through?**

That depends on where, in this Claude for Manufacturing skill. A hard disqualifier at step 3 stops the chain before step 4, where the estimator would send questions; the inquiry stays open and the estimator may override. If the estimator declines at Gate 2, the bid/no-bid confirmation, the `quote-build` skill blocks, and reopening is a new decision, not a quote. If the estimator declines the estimating model at Gate 3, no geometry-derived hours are used. The way forward is to correct the model and re-confirm it, or to confirm the operation list from the remaining rungs of the hours ladder, and then price.